**Q: We're skipping interim analyses. With Anthropic's clinical-trial-protocol skill, that means nothing can end the study before enrollment is complete, correct?**

Not correct. When no interim analyses are planned, the clinical-trial-protocol skill in Anthropic's life-sciences repository has the protocol state that there are no formal efficacy or futility analyses and that the study continues to full enrollment unless safety concerns arise. That exception leaves room for an early end. Investigators monitor safety continuously, and a data and safety monitoring board (DSMB) or safety monitoring committee (SMC) reviews aggregate data at a frequency that the protocol fills in. The DSMB operates under a charter and may recommend termination.